The `webhook-signature` header accompanies `webhook-id` and `webhook-timestamp` on each HMAC-signed Claude Managed Agents webhook delivery. Your code should hand the headers, untouched, to the beta SDK method `client.beta.webhooks.unwrap()`. Custom verification against a single `X-Webhook-Signature` header is wrong, because that is not the wire format. In Python with Flask:

```python
event = client.beta.webhooks.unwrap(
    request.get_data(as_text=True),
    headers=dict(request.headers),
)
```